**Q: Zoom has "Get meeting recordings", "List all recordings" and "List an account's recordings". They sound alike, so how do their scopes differ?**

Each has its own resource name. The Zoom plugin's `granular-scopes.md`, in Anthropic's knowledge-work-plugins repository, maps them to OAuth scopes as follows:

| Endpoint | Scope name | Forms listed |
|---|---|---|
| Get meeting recordings | `cloud_recording:read:list_recording_files` | base, `:admin`, `:master` |
| List all recordings | `cloud_recording:read:list_user_recordings` | base, `:admin`, `:master` |
| List an account's recordings | `cloud_recording:read:list_account_recordings` | `:admin`, `:master` only |

For the account-wide endpoint, the only entries are `cloud_recording:read:list_account_recordings:admin` and `cloud_recording:read:list_account_recordings:master`, with no unsuffixed version.